A colleague's snippet is pasted into the chat of a car-wash chain's engineering team. It shows a Messages API request that keeps processing in the US, with the setting alongside the request's other parameters. The developer defining a membership-questions agent in Claude Managed Agents is about to copy the layout.

The name carries over, but the position doesn't. `inference_geo` pins the geography that serves model requests, and the Messages API takes it as a top-level request parameter. Managed Agents takes it only nested inside the `model` object, never at the top level, even though fields such as `name` and `system` sit there:

```json
{
  "name": "Membership helper",
  "model": {"id": "claude-opus-5-6", "inference_geo": "us"}
}
```

The value is `"us"` or `"global"`, it must be in the workspace's `allowed_inference_geos`, and a model that lacks geographic inference pinning returns a 400.